The `model` object of a Claude Managed Agents agent needed attention after November 30, 2026 if it set `speed: "fast"` on Claude Opus 4.8, since fast mode was removed for that model on that date. To stay on Claude Opus 4.8, send an update whose `model` object omits `speed` and repeats every setting worth keeping. The update produces a new agent version. Putting that version to use requires the same changes that apply when a model is retired.